CiteLLM is a connector listed in the Claude marketplace on claude.com, where its page carries an "Add to Claude" option. It describes itself as "the verification layer for answers from your PDFs." By its own account, CiteLLM attaches a citation to each answer that Claude gives about a PDF, pointing to the page and passage behind that answer.